Humanities graduates might have a marginal advantage with Claude Code, one founder suggested, because communication with AI happens through language. He reasoned that someone skilled at building well-organized ordinal lists, nested bullet points and well-thought-out processes may write prompts that execute better, and that an understanding of language and critical thinking is enough to use the tool well. This was the opinion of Vulcan Technologies CEO Tanner Jones, quoted in Anthropic's November 17, 2025 article on three YC startups.